**When one line's export is missing**

A report can quietly get shorter when one line's or one system's export fails to arrive, and a reader may never notice what dropped out. To prevent that, the skill is meant to cover whatever data is available while naming explicitly the piece that is absent, so the result is presented as partial. Anthropic's Claude for Manufacturing plugin sets this rule in its shared guidance titled "Absent is not zero, and stale is not current."